**Briefing: working limits for the coding agent in a shared workshop room**

*Setting.* "Ship Your First Managed Agent" is a Claude Managed Agents workshop kept in Anthropic's GitHub repository anthropics/cwc-workshops, under ship-your-first-managed-agent. The learner writes no code. They paste a prompt for each part and then converse with the resulting agent, while a coding agent does the writing under the notes in AGENTS.md.

*One key, many people.* AGENTS.md notes that a whole room may share one API key. To keep participants' resources apart, the coding agent creates cloud resources only through `state.sync(...)`. Every `name=` argument uses `state.name(...)`, and every `metadata=` argument uses `state.owner()`.

*The key itself.* The coding agent is told never to print, log or paste the API key. The key also stays out of prompts, events and resources.

*Removal.* Deleting or archiving anything directly through the API is off limits to the coding agent. The workshop has a script that does this safely:

```
python cleanup.py
```

*Files.* Edits go to `agent.py`, and to the files listed as optional changes only when the learner asks. Four files are fixed: `provided.py`, `state.py`, `check.py` and `cleanup.py`. The `solutions/` directory is the answer key, and the coding agent may not open it. Its references are instead the comments on the stub functions in `agent.py` and the installed `anthropic` package.